**How did AirOps pick Claude over other models?**

It ran benchmarks. AirOps, a startup that helps marketing teams create content for AI search, tests models against an internal quality framework that balances four things: structure, accuracy, information gain and discoverability. Anthropic's case study reports that Claude consistently scored highest on the dimensions that matter most for marketing content. AirOps CEO Alex Halliday singled out Opus, without naming a version: "Opus consistently outperformed on what matters for marketing: natural writing, instruction following, and voice consistency across long-form content." These results come from AirOps' own internal framework.